An archived project in claude.ai is an ordinary target for the Admin API's project tag endpoints, a beta feature for eligible Claude Enterprise organizations. Project tags are labels such as `cost_code` that group usage and cost in reports. Reading or setting them on an archived project takes the usual request, as in this Python SDK read:

```python
client = anthropic.Anthropic()

project_tags = client.beta.organization.apps.projects.tags.retrieve(
    "claude_proj_01KGp4eZNug9ri4kE35RSppq"
)

for key, value in project_tags.tags.items():
    print(f"{key}: {value}")
```

The call is identical whether or not that project is archived.